An engineer at a game studio is building a tool that reasons through quest logic. She has heard of two Claude models released on November 9, 2026, and wonders which one her studio can call, and whether it runs on the cloud account the studio already has.

Access differs between the two. Claude Mythos 5.2 (`claude-mythos-5-2`) is open only to organizations verified through Anthropic's verification programs, the Cyber Verification Program being one example. A studio without such verification uses Claude Fable 5.2 (`claude-fable-5-2`), which is offered on these platforms:

- the Claude API
- Amazon Bedrock (`bedrock-runtime`)
- Claude Platform on AWS
- Claude Models on Google Cloud (Anthropic managed)
- Claude Models on Google Cloud (Google managed)
- Claude in Microsoft Foundry

Whether the studio works on AWS, Google Cloud or Microsoft Foundry, Claude Fable 5.2 has an offering there.